After redirecting Claude Code's scratch files to a deeply nested folder on her Mac, a build engineer notices that a sandboxed Bash command prints a different, shorter `$TMPDIR`. She suspects her change was lost.

Her `CLAUDE_CODE_TMPDIR` override is working: Claude Code's own temp files always use it. What Bash commands see follows separate rules. On macOS and Linux, when the override is a long path, sandboxed Bash subprocesses receive a short fallback `$TMPDIR` under the system default, since some tools fail when temp paths get too long. Unsandboxed Bash commands inherit her shell's `$TMPDIR` when it is set.

Her teammate on native Windows gets another result. If his shell doesn't set `$TMPDIR`, a Bash command that references `$TMPDIR` receives his `CLAUDE_CODE_TMPDIR` override, or `%TEMP%` when he hasn't set one.